`/cma-server/` is the path prefix that the new release calls after you upgrade self-hosted Claude Managed Agents from 0.16.0 or earlier. If your proxy or firewall has rules for `/cma-onprem/` paths, add the same rules for `/cma-server/`, or requests to the new release can fail. The `/cma-onprem/` rules stay in place as well, because old sandboxes and the console on your server still use those paths. The proxy or firewall ends up with matching rules for both prefixes.